Adding `--dry-run` to `ant apply` (`ant` CLI 1.30.0 or later) makes the command report and stop. It prints the detailed plan, meaning the fields of every Claude API resource it would create and a field-by-field diff of every resource it would update. It then exits, and nothing has been changed.

```bash
ant apply agents/summarizer.md --dry-run
```